`client.skills.retrieve()` in the Claude Python SDK fetches details about one Agent Skill, a folder of instructions, scripts and resources that extends Claude. The Skill is selected with the `skill_id` argument. The returned object includes `display_name`, `latest_version_id` and `created_at`.

```python
client = anthropic.Anthropic()

skill = client.skills.retrieve(skill_id="skill_01AbCdEfGhIjKlMnOpQrStUv")

print(f"Skill: {skill.display_name}")
print(f"Latest version: {skill.latest_version_id}")
print(f"Created: {skill.created_at}")
```